`=?base64?{value}?=` is the wrapper that signals a Base64-encoded value in an `Mcp-Param-{Name}` header, the custom header that carries a tool parameter under Model Context Protocol (MCP) SEP-2243 (Streamable HTTP transport, created 2026-02-04). It is used for strings with a leading or trailing space, a leading tab, a newline, a carriage return or non-ASCII characters. The values `" us-west1"` and `"日本語"` become:

```http
Mcp-Param-Region: =?base64?IHVzLXdlc3Qx?=
Mcp-Param-Text: =?base64?5pel5pys6Kqe?=
```

Base64 is an encoding, not encryption, and gives no confidentiality. The SEP is Final; the current MCP specification is authoritative.